Backstage at a touring theater, an assistant fetches the show's cue sheet through a `get_cue_sheet` tool and checks venue equipment through several others. Once the server began dropping old tool output, the developer started re-fetching the cue sheet every few turns so it would not vanish.

A setting makes the workaround unnecessary. Tool result clearing (`clear_tool_uses_20250919`), part of context editing on the Claude API under the beta header `context-management-2025-06-27`, has an `exclude_tools` option. It takes a list of tool names whose uses and results are never cleared. No tool is on the list by default.

```python
context_management={
    "edits": [
        {
            "type": "clear_tool_uses_20250919",
            "exclude_tools": ["get_cue_sheet"],
        }
    ]
}
```

Old equipment checks remain eligible for clearing while the cue sheet stays in the prompt. The protected results keep taking up context.